**AWS STS actions required by a self-hosted worker**

AWS Security Token Service (AWS STS) contributes two actions to the permissions of a Claude Managed Agents (beta) self-hosted worker on Claude Platform on AWS: `sts:GetWebIdentityToken` and `sts:TagGetWebIdentityToken`. The IAM principal the worker runs as needs both of them. You grant them in a policy that you author, and they come on top of the `AnthropicSelfHostedEnvironmentAccess` managed policy attached to the same principal.